When old tool results should be cleared from a Claude API conversation, a Go program adds a context edit to its `anthropic.BetaMessageNewParams` and enables the beta `anthropic.AnthropicBetaContextManagement2025_06_27`. As an illustration, this edit sets an input-token trigger of 30000, a tool-use keep value of 3 and a clear-at-least value of 5000 input tokens. The Anthropic Go SDK expresses it as `BetaClearToolUses20250919EditParam`:

```go
ContextManagement: anthropic.BetaContextManagementConfigParam{
    Edits: []anthropic.BetaContextManagementConfigEditUnionParam{
        {OfClearToolUses20250919: &anthropic.BetaClearToolUses20250919EditParam{
            Trigger:      anthropic.BetaClearToolUses20250919EditTriggerUnionParam{OfInputTokens: &anthropic.BetaInputTokensTriggerParam{Value: 30000}},
            Keep:         anthropic.BetaToolUsesKeepParam{Value: 3},
            ClearAtLeast: anthropic.BetaInputTokensClearAtLeastParam{Value: 5000},
        }},
    },
},
```